"Building AI agents for financial services" is an article that Anthropic published on claude.com on October 30, 2025, filed under the Claude Platform product. Its subject is how financial institutions deploy autonomous AI systems to improve their operations while navigating regulatory complexity and risk. The listed reading time is 16 minutes.